Researchers share compressed datasets with a climate-data portal, and an agent opens each one's summary file to write a description. The developer searches for a toggle that confines the agent to that one file.

In a Claude Managed Agents (beta) cloud environment, reading a file with `read` can bring in more. `CLAUDE.md` and `AGENTS.md` files load as instructions from the file's directory and from its parent directories, up to the sandbox's working directory. Files that they reference with `@` and a path, such as `@docs/setup.md`, load as well, up to five references deep.

A reference is not confined to the dataset's folder. It can point anywhere in the sandbox, for example `@/etc/hosts`. No setting turns this loading off except disabling `read`, so he has to treat each outside archive as untrusted input.